Calling Claude Managed Agents on Amazon Bedrock (beta) without an SDK requires the REST API reference. Writing IAM policies requires the permission lists for both the signing role and the session's role. Starting from nothing requires setup steps for the AWS account, the IAM roles and the sandbox. All three needs lead to one place, which holds the setup steps and permissions and links to the REST reference: AWS's guide to Claude Managed Agents.